Grace's CRM shows a deal in the same stage it held a month ago, though her shared checklist with the buyer has moved on considerably. Prep based on that field, plus one recent call, misses both the real status and the buyer's recurring worry. In Claude Cowork, the sources she supplies for call prep solve each gap. Naming the last three Gong calls in the prompt gives Claude enough history to spot what the buyer keeps returning to, which is where "what they care about" comes from. Keeping the mutual action plan and her own notes in the working folder, the folder Claude reads from, means deal status comes from the document she actually maintains, not just the CRM stage field.